Noor's team describes its OAuth client in a Client ID Metadata Document, and that document registers the return path `/callback`. When she tests their remote Model Context Protocol (MCP) server in the browser, her tool uses `/oauth/callback`, which doesn't match. She would prefer to leave the shared document alone.

The MCP Inspector's web client has a setting for this. Its callback always follows the origin of the page, but the path is configurable when a registration lists a different same-origin path. Noor opens **Client Settings → OAuth Redirect → Callback path** and enters `/callback`. The web client then sends and listens on `<origin><path>`, which at the default origin is `http://127.0.0.1:6274/callback`. The value is saved as `oauthCallbackPath` in `client.json`, the file of install-level client settings. The setting concerns the web client; the CLI and TUI change their callback with `--callback-url`.